**Shortening old tool results in place**

*Chatty question, sorry. Our Claude API app goes back and replaces bulky tool results from earlier turns with one-line stubs. A reviewer wrote "preserved thinking?" on the PR and nothing else. What did they mean?*

They noticed that your code edits conversation history. Under preserved thinking, the API checks some history edits, so any application that changes already-sent content is a candidate for a preserved-thinking migration. Look up which edits are checked in the Preserved Thinking documentation and compare them against what your stubbing does. There is a second reason to care: editing anything already sent can also restart the prompt cache.